Two needs prompted a pair of additions to Claude Managed Agents: running an agent automatically at set times, and letting it reach CLI tools and authenticated services securely. Anthropic met the first with scheduled deployments and the second with environment variables stored in vaults. When the company introduced them, each was available as a public beta on the Claude Platform.